Two developers at a transit startup are preparing servers for Claude's Connectors Directory. Wei's server returns public bus timetables. Amara's server lets Claude change a rider's saved routes in that rider's account. Both wonder whether they need a sign-in flow, and Amara worries that she must be approved first before sign-in will function.

What the tools touch decides the answer. A connector (a remote MCP server listed in the directory) must use OAuth 2.0 when its tools act on a user's account, so Amara implements OAuth 2.0. A connector serving public data can go without authentication, so Wei can skip it.

Amara has nothing to wait for. Authentication works with Claude's client without Verified status and without any separate approval. She should confirm that it works before she opens the developer portal, because working authentication is part of the pre-submission checklist.